Farid, an Owner of his company's Claude organization, tracks pull request review costs in a spreadsheet and would prefer a ceiling.

For Claude Approvals, the GitHub check whose policies start billed Code Reviews and classifier runs, he can set spend limits at **Organization settings > Usage** (claude.ai/admin-settings/usage), which takes an Owner role. Any of three limits applies:

* The organization's spend limit for usage credits covers Approvals.
* Code Review's limit covers a policy's reviews together with Code Review's other reviews. Under **Services**, he opens the **Claude Code Review** row's menu and selects **Edit spend limit**.
* The classifier runs' limit is set the same way from the Approvals row, which has no limit when it appears.

An organization billed by a reseller asks that reseller for a limit.